The head of operations at a regional freight company has been asked by her board to explain how the business should start using AI that can carry out tasks on its own. She wants something written for companies rather than hobbyists, and she wants it grounded in what working teams have done.

Anthropic published a guide on claude.com that fits this request. Its title is "Building Effective AI Agents: Architecture Patterns and Implementation Frameworks." The guide is aimed at enterprise AI transformation, and Anthropic describes its content as "proven strategies from Anthropic's customers and internal teams." That gives her two sources of experience in one document: companies that use Anthropic's products, and the teams inside Anthropic. She can find it at https://claude.com/resources/guides/building-effective-ai-agents, where it is listed as a 63-minute read.